Claude Managed Agents does not offer the display setting for progress updates, the short notes that Claude writes between tool calls. The reason is structural: the setting lives under `thinking`, and an agent in Managed Agents has no `thinking` field. Only the Messages API accepts `thinking.display` set to `"updates"`, where it is in beta under `thinking-display-updates-2026-08-18`. A developer who builds on Managed Agents tracks what the agent is doing through session events.